"The review session was interrupted before it could finish. A new review of this commit has been queued automatically." is a message that can appear in the summary of the **Claude Code Review** check run on a GitHub pull request. It comes from Code Review, the pull request review feature of Claude Code, and it means that a replacement review of the same commit is already lined up. The right response is to wait for that new review. The manual retriggers, a `@claude review` comment or a re-run, are meant for failed or timed-out reviews whose summary lacks this message.